Farid's storytelling app waits for Claude to finish a whole reply before any speech begins, and he would like the narrator to start sooner.

One option in the Claude Cookbook's ElevenLabs voice assistant notebook (Python) is sentence-by-sentence streaming. It streams `claude-haiku-5-5` with `messages.stream`, appends text from `stream.text_stream` to a buffer, and watches for `.`, `!` or `?`:

```python
import re

sentence_pattern = re.compile(r"[.!?]+")
sentence_buffer = ""

# inside: for text in stream.text_stream:
sentence_buffer += text
if sentence_pattern.search(sentence_buffer):
    sentences = sentence_pattern.split(sentence_buffer)
```

Each complete sentence goes straight to ElevenLabs `text_to_speech.stream` with `eleven_turbo_v2_5`, and the last element stays in the buffer.

The cost is audio quality. Every sentence is synthesized independently, without context about what follows, so prosody (rhythm, stress, intonation) does not flow and the result sounds disconnected and unnatural. The notebook points to ElevenLabs' WebSocket API, which accepts streaming text without sentence buffering, as the fix.